**Q: I'm getting audio from a Zoom meeting over RTMS as one combined stream, and the metadata has no user ID. How can I tell who's talking?**

Use `onActiveSpeakerEvent`. According to the Zoom plugin's RTMS SDK quickstart, when audio metadata is missing the userId on a mixed stream, that callback is the way to identify the speaker. A mixed stream is the `dataOpt: 1` option of `setAudioParams` in the `@zoom/rtms` SDK, while `dataOpt: 2` gives multi-streams, per participant. The callback fires when the active speaker changes and receives a timestamp, a user ID and a user name:

```javascript
client.onActiveSpeakerEvent((timestamp, userId, userName) => {
  console.log(`Active speaker: ${userName}`);
});
```

The quickstart's complete example registers this callback alongside `onAudioData`, before calling `client.join(payload)`.